A team lead has written a set of in-house instructions for Claude Code in `.claude/skills/` and wants Claude to work from those, without the extras that ship with the tool.

The Boolean setting `disableBundledSkills` fits. Bundled skills and bundled workflows are the ones included with Claude Code. The key is unset by default, so bundled skills load. It can go in any settings file, including the project's `.claude/settings.json`:

```json
{
  "disableBundledSkills": true
}
```

When the value is `true`, Claude Code removes bundled skills and bundled workflows, and it hides built-in commands such as `/init` from the model. Her developers can still type those built-in commands themselves. The team's own material keeps working, because skills from installed plugins, `.claude/skills/` and `.claude/commands/` are unaffected.